**Finding the token count before context management**

If a request uses context management, which governs things like clearing function results across requests, you may want the size of the input before any of that took effect. The Claude API's beta token counting endpoint (`POST /v1/messages/count_tokens`) reports that earlier figure as `original_input_tokens`. Look for it inside the response's `context_management` field, of type `BetaCountTokensContextManagementResponse`. Because this field can be null, check for that before reading the number.